Background Bash and PowerShell commands in Claude Code were changed in version 2.1.285 to stop after a time limit. The limit is the command's `timeout` used with `run_in_background`, which defaults to 30 minutes and can be at most 2 hours. Claude is notified when one of these commands is stopped.